A crossword app offers hints written by Claude through the Messages API. Each month its developer joins a file of token counts to a file of player accounts by timestamp, and the matches are often wrong.

What she wants is Claude activity connected to the people who caused it. Mixpanel is an Anthropic partner that accepts Claude OpenTelemetry (OTel) traces and ties them to your users. A trace is the full record of one request, and token usage is included with both SDK tracing and API tracing.

She has two ways to start. SDK tracing means installing the Anthropic SDK and registering a tracer provider, with no permission needed. API tracing means an Admin adds a destination in the Claude Console or with the Admin API; it works on the Claude API, Claude Platform on AWS and Claude Models on Google Cloud (Anthropic managed).